**Q: I'm new to closing books in Xero. Where does the month-end-prep skill get the full list of the month's transactions?**

From three places, because Xero offers no single read that returns a monthly transaction register. The month-end-prep skill in Anthropic's Small Business plugin builds the register, the record of every line item for the close, from three separate pulls:

- Bills: `get_bills` with `include_line_items=true` returns supplier invoices, both paid and unpaid.
- Invoices: `get_invoices` with `include_line_items=true` returns customer invoices, both paid and unpaid.
- Bank queue: `get_bank_account_transactions` returns bank-feed lines, both reconciled and unreconciled.

Together these three parts make up what "every line item" means for a Xero close.